**Sizing the token limit for short answers**

A classifier that expects a one-word label might set a very tight output limit. With Claude Fable 5.2 on the Messages API, that limit has to cover the model's thinking as well as the label. If the thinking consumes it, the reply ends after the `thinking` block, the label never appears, and the stop reason is `"max_tokens"`. Lowering the effort level, which controls thinking depth, is one fix. The other is increasing the parameter that sets the limit, `max_tokens`.